The ai-inventory skill, which keeps an EU AI Act system inventory in Anthropic's ai-governance-legal plugin (claude-for-legal repository), begins by having Claude read the plugin's configuration file:

```
~/.claude/plugins/config/claude-for-legal/ai-governance-legal/CLAUDE.md
```

Two conditions stop the skill at this step: the file does not exist, or it still contains `[PLACEHOLDER]` markers. In either case the skill tells Claude to direct the user to `/ai-governance-legal:cold-start-interview` first.